A plant-care app's Python backend should try accelerated answers, accept normal speed when throttled, survive server hiccups, and give up on malformed requests. One recursive helper around fast mode (`speed="fast"`) on the Claude API handles all four:

```python
client = anthropic.Anthropic()


def create_message_with_fast_fallback(max_retries=0, max_attempts=3, **params):
    try:
        return client.with_options(max_retries=max_retries).messages.create(**params)
    except anthropic.RateLimitError:
        if params.get("speed") == "fast":
            del params["speed"]
            return create_message_with_fast_fallback(max_retries=max_retries, **params)
        raise
    except (
        anthropic.APIStatusError,
        anthropic.APIConnectionError,
    ) as error:
        if isinstance(error, anthropic.APIStatusError) and error.status_code < 500:
            raise
        if max_attempts > 1:
            return create_message_with_fast_fallback(
                max_retries=max_retries, max_attempts=max_attempts - 1, **params
            )
        raise
```

A rate limit on a fast request deletes `speed` and calls the helper again at standard speed, with a prompt cache miss; any other rate limit is raised. Status errors below 500 are raised immediately. Remaining status errors and connection errors are resent with `max_attempts - 1` while `max_attempts > 1`, which replaces the SDK retries that `max_retries=0` switches off.